**Q: The command in my Agent Skill's `SKILL.md` started as a simple tool call and has turned into a monster. At what point should it become a script?**

The test is whether the command is hard to get right on the first try. In an Agent Skill, a one-off command works well when you invoke a tool with a few flags, such as:

```bash
npx eslint@9 --fix .
```

Once a command grows complex enough to fail that test, a tested script in the skill's `scripts/` directory is more reliable. Move the logic there, test it, list the script in `SKILL.md`, and replace the long command with a short call by relative path:

```bash
bash scripts/validate.sh "$INPUT_FILE"
```

From your description, yours is ready to move.